Dynamic filtering means that Claude writes and runs code against content retrieved by the Claude Platform web fetch tool before any of it reaches the context window. Relevant information stays and the remainder is discarded, so token consumption drops while response quality is maintained. Claude 4.6 and later models have this ability, as does Claude Mythos Preview. It needs tool version `web_fetch_20260209` or later, for example in a Python Messages API call:

```python
tools=[{"type": "web_fetch_20260209", "name": "web_fetch"}]
```